Noor has inherited a colleague's Zoom server that already receives events and calls the API. As the operations engineer now responsible for it, she wants to know what finishing and running it involves.

The server uses Zoom Rivet, a Node.js framework for Zoom integrations, and the `rivet-sdk` skill in the partner-built Zoom plugin for Claude closes its Rivet lifecycle pattern with two steps that apply. Step six is to persist tokens and state for OAuth workloads and to enforce signature verification. Step seven is ongoing: monitor module-specific failures, and rotate secrets and version in step with the changelog cadence. Both come after step five, in which receivers are started and `/zoom/events` is exposed to Zoom. For Noor, that means checking token storage and signature verification first, then watching each module for failures.